**How do I set a budget for my whole organization?**

*Using Claude Models on Google Cloud (Anthropic managed). I want to hold spending below our tier's cap. Oddly, Monthly spend limit already shows a number nobody entered.*

That number is your usage tier's monthly spend cap. Until you set the organization-wide **Monthly spend limit** yourself, it displays the tier's cap, or **No limit set** if your tier has no cap.

To view the cap or choose a lower amount, open the Claude Console, go to `platform.claude.com/spending/spend-limits`, and set **Monthly spend limit**. Have an email address ready. A limit needs at least one recipient for spend limit emails, and the Claude Console asks for one if you haven't added any yet.